Pelanor's Claude-powered features accounted for 40-50% of the company's new business, or nearly half, according to Anthropic's case study. The figure is based on what prospects prioritize during evaluations of the product. Pelanor is a small Europe-based company whose FinOps platform, a tool for understanding cloud spending, uses Claude to answer questions about costs in natural language.